**What comes back when an organization member is fetched**

Requesting one organization member from the Claude API by user ID produces a single object describing that person. The request goes to `GET /v1/organizations/users/{user_id}`, an operation titled Get User that the Claude API reference files under its beta organization endpoints. Code that handles the result is working with the return type listed for this endpoint, which is named `BetaOrganizationUser`.